**Our team curates the background pictures for our Zoom Rooms. What does the API offer for browsing and organizing them?**

The background image library lives under `/rooms/content/background`, part of the Zoom Rooms Content tag. Per the Rooms reference in the Zoom plugin for Claude, it covers contents, defaults and folders:

```
GET              /rooms/content/background/contents
GET|DELETE       /rooms/content/background/contents/{contentId}
GET              /rooms/content/background/defaults
GET|POST         /rooms/content/background/folders
GET|PATCH|DELETE /rooms/content/background/folders/{folderId}
```

`GET` on `/contents` lists the library's contents, and a single item can be read or deleted by `contentId`. The `/defaults` path lists the default library contents. Folders are listed with `GET` and added with `POST`, and one folder can be read, updated or deleted by `folderId`. Adding or updating content happens elsewhere, at `/zrbackground/files`.